**A swallowed TypeError in Anthropic's browser-use-demo**

A constant fallback to plain text search was the symptom of a hidden bug in Anthropic's browser-use-demo quickstart (anthropics/claude-quickstarts). Behind it was a `TypeError` that the code swallowed instead of surfacing. The demo's changelog traces the error to `temperature`, an argument that versions 1.0 and later of the `anthropic` SDK no longer accept. Deleting it from the `messages.create()` call in `browser_use_demo/tools/browser.py` was the fix made on 9/29/26, and the affected action was `find`.